**How to subscribe to Claude Pro from the Claude app for iOS**

You can buy the Claude Pro plan directly inside the Claude app for iOS. The sign-up takes place in the app and ends as an in-app purchase, which means a payment that you complete within the app. The path has five steps, and the taps below appear in the order you make them.

1. Launch the Claude app on your iOS device and open the side menu.
2. Look at the bottom left and tap the control there. It appears as a gear, or as your initials or photo. This control opens Settings.
3. In Settings, find the card titled "Get more Claude" and tap "Upgrade" on it.
4. Tap "Get Pro plan." This is the tap that selects Claude Pro.
5. Follow the payment instructions to complete your in-app purchase.

The steps divide into two parts. Steps 1 and 2 are navigation: they take you from the opened app to Settings by way of the side menu. Steps 3 to 5 are the purchase: "Upgrade" starts it, "Get Pro plan" names the plan, and the payment instructions finish it.

Step 2 is the one whose appearance varies. A gear, a set of initials and a photo at the bottom left are three appearances of the same control, so tap whichever one the app shows you.